Sofia writes Python automation for a retailer and wants her new Claude Agent SDK script to report everything to the company collector: timings, counters, and event records. The collector expects a bearer token.

She can export all three OpenTelemetry signals by putting the variables in a dictionary and passing it through `ClaudeAgentOptions(env=...)`. Python merges it on top of the inherited environment. `CLAUDE_CODE_ENHANCED_TELEMETRY_BETA` is there for traces, which are in beta, and `otlp` selects the OpenTelemetry Protocol exporter. The Claude Code CLI exports the data while the loop consumes the response stream.

```python
import asyncio
from claude_agent_sdk import query, ClaudeAgentOptions

OTEL_ENV = {
    "CLAUDE_CODE_ENABLE_TELEMETRY": "1",
    "CLAUDE_CODE_ENHANCED_TELEMETRY_BETA": "1",
    "OTEL_TRACES_EXPORTER": "otlp",
    "OTEL_METRICS_EXPORTER": "otlp",
    "OTEL_LOGS_EXPORTER": "otlp",
    "OTEL_EXPORTER_OTLP_PROTOCOL": "http/protobuf",
    "OTEL_EXPORTER_OTLP_ENDPOINT": "https://collector.example.com:4318",
    "OTEL_EXPORTER_OTLP_HEADERS": "Authorization=Bearer your-token",
}


async def main():
    options = ClaudeAgentOptions(env=OTEL_ENV)
    async for message in query(
        prompt="List the files in this directory", options=options
    ):
        print(message)


asyncio.run(main())
```